**A research notebook on Claude Platform on AWS**

A team builds a literature-review assistant for graduate students on Claude Platform on AWS. Sessions grow huge, and the team wants earlier discussion boiled down while the student asks the next question. One teammate proposes using a Claude Mythos model.

The right tool is background compaction, a Messages API beta (header `compact-2026-09-04`) that generates a summary during the ongoing conversation and swaps it in on arrival. The teammate's proposal runs into a limit, though: Claude Platform on AWS lists no Claude Mythos model for this feature. The team can choose among fourteen others:

- Claude Fable 5.2, 5.1 and 5
- Claude Opus 5.6, 5.5, 5, 4.8, 4.7 and 4.6
- Claude Sonnet 5.6, 5.5, 5 and 4.6
- Claude Haiku 5.5

Any of these lets the assistant keep answering on the full history until the summary is ready.